On a fresh laptop, the author of a genealogy note-taker restores old dotfiles, sets the Google Cloud project, and runs `ant`. The CLI halts. The restored files export `ANTHROPIC_PROFILE` with the name of a configuration profile that was never copied to this machine.

The `ant` CLI stops with an error when the named profile doesn't exist. Recreating it wouldn't suit this job, which targets Claude Models on Google Cloud (Anthropic managed), the Claude API reached through a Google Cloud project. A profile named by `--profile` or `ANTHROPIC_PROFILE`, an API key, or an authentication token can each be used by the CLI instead of the Google Cloud settings. Clear all of them first:

```bash
unset ANTHROPIC_PROFILE ANTHROPIC_API_KEY ANTHROPIC_AUTH_TOKEN
```

Drop any `--profile` flag as well. When more than one credential is set, the CLI prints a note naming the one it uses.